# Worked example: one laptop's time on Claude for Government with Claude Code

An IT administrator sets up a laptop for a developer who will use the Claude Code command-line tool with Claude for Government, where the tool is in early access. The laptop has Claude Code 2.1.336 or later from the standard installer, plus managed settings in a system-level location that send the developer to the agency's gateway sign-in.

**First use.** The developer starts `claude` and signs in on the **Cloud gateway** screen. That sign-in is what brings the organization's settings from the **Config** page to the tool. Claude Code requests them before every start and once an hour during a running session.

**A newer version is needed.** The laptop has not updated on its own, because the managed settings switch background updates off. Before sign-in on a standard install, `claude doctor` reports auto-updates as disabled by `CLAUDE_CODE_DISABLE_NONESSENTIAL_TRAFFIC`. The administrator has two routes: ship the version through the agency's software deployment tooling, or have the developer update it. Since this laptop used the standard installer, the developer runs:

```
claude update
```

A colleague whose copy came from a package manager would update through that package manager.

**Leaving the setup.** Later the laptop no longer belongs in the Claude for Government setup. The steps run in this order. Everyone who uses the laptop signs out in a terminal:

```
claude auth logout
```

The administrator then deletes the managed settings from the device.